**The `status` update in `tool_record_decision`**

`tool_record_decision`, the Python handler behind the `record_decision` custom tool in the Claude Cookbook fraud review agent (Claude Managed Agents with MongoDB Atlas), finishes its writes by changing the transaction's `status` to the past tense of the decision:

```python
status = {"approve": "approved", "reject": "rejected"}.get(decision, decision)
db["transactions"].update_one({"transaction_id": transaction_id}, {"$set": {"status": status}})
```

The past-tense values match `DECIDED_STATUSES`, the status filter used by precedent search. A case decided now is therefore eligible to appear as precedent in later reviews.